**Q: Second customer wants ZDR. Accept the terms again?**

A: No. When end customers apply to Anthropic for zero data retention (ZDR) on Claude Platform, the first two steps happen only once for you as the vendor: step 1, separating traffic, and step 2, accepting the Platform Zero Data Retention terms. Steps 3–6 are the ones you repeat for every end customer. For your second customer, start at step 3 by creating a user profile for them, then send them an enrollment link in step 4, and carry on through steps 5 and 6, checking for approval and moving their traffic.